**I'm putting together an agent with Managed Agents on Amazon Bedrock and want to control how many tokens it burns. Is there a setting for that, and which models can I pick?**

The setting is `effort`, placed on the agent's model object or in a session's model override. For Managed Agents on Amazon Bedrock it works with 17 models: Claude Fable 5.2, Claude Fable 5.1, Claude Fable 5, Claude Mythos 5.2, Claude Mythos 5.1, Claude Opus 5.6, Claude Opus 5.5, Claude Opus 5, Claude Opus 4.8, Claude Opus 4.7, Claude Opus 4.6, Claude Opus 4.5, Claude Sonnet 5.6, Claude Sonnet 5.5, Claude Sonnet 5, Claude Sonnet 4.6 and Claude Haiku 5.5. Leaving it unset gives you a default level, and for some models that default is not the same as the Messages API default.